**Q: I was looking for "enabled" and "disabled" events for our GitHub integration in the Compliance API and can't find types with those names. All I see is created, deleted and updated. Are on/off toggles just not logged?**

They are logged, under the names you already found. In the feed from `GET /v1/compliance/activities`, `claude_github_integration_created` means that a GitHub integration was enabled for the organization. Its counterpart, `claude_github_integration_deleted`, means that a GitHub integration was disabled for the organization. The third type, `claude_github_integration_updated`, means that the integration's configuration was updated. So read "created" as switched on and "deleted" as switched off. These are separate from the `ghe_configuration_*` types, which track GitHub Enterprise configurations.